Classifier refusals occur on those Claude models that have safety classifiers able to decline a request; this applies to some models, not to all of them. The notable property is the form of the decline: it arrives as a normal response from the Claude API and is not raised as an error. Error handling on its own therefore does not detect a classifier refusal.